**Reading academy enrollments from Rust**

An organization's academy enrollments are fetched as `Page<AcademyEnrollment>` from the endpoint `GET /v1/organizations/academy/enrollments`. Developers working with Anthropic's Rust SDK get there by chaining `client.organization()`, `academy()` and `enrollments()`, then awaiting `list` with an `EnrollmentListParams` value. Because `list` is the sole method of `client.organization().academy().enrollments()`, that resource cannot create, change or delete an enrollment.